`AWS authentication failed` in Claude Code calls for these steps:

1. Refresh credentials in case they expired. Run the `awsAuthRefresh` command named in the message when one is set, or renew your SSO sign-in, access keys, API key, or proxy token yourself.
2. If credentials are current, confirm the required IAM permissions are attached to your identity and the selected model is enabled for your account and region.
3. Run `aws sts get-caller-identity` to see which identity your requests use.

If the hint says credentials are managed by this environment, skip these steps and retry or contact your administrator.